Anthropic's Usage and Cost Analytics API is where organization-wide tracking of fast mode happens. Fast mode runs supported Claude models, such as Claude Opus 5.5, at up to 2.5x higher output tokens per second and is billed at premium prices. The `usage.speed` field in a Messages API response covers only that one request, whereas the Usage and Cost Analytics API tracks fast mode usage and costs across the organization.